**Q: I'm new to this. I want to give Claude standing instructions, like "act as a coding helper", before the user says anything. Where do those go in a TypeScript request?**

Those instructions are the system prompt. In the Claude API TypeScript SDK it goes in the top-level `system` parameter of `client.messages.create`, next to `model` and `messages`. A string is the simplest form:

```typescript
const response = await client.messages.create({
  model: "claude-opus-5-6",
  max_tokens: 16000,
  system: "You are a helpful coding assistant.",
  messages: [{ role: "user", content: "How do I read a JSON file?" }],
});
```

The parameter also accepts an array of text blocks. That shape lets you attach `cache_control`, the prompt caching marker, to a block:

```typescript
system: [
  { type: "text", text: STABLE_SYSTEM, cache_control: { type: "ephemeral" } },
],
```

Here `STABLE_SYSTEM` is your own constant holding the prompt text.